`CLAUDE_CODE_CHILD_SESSION` is a marker that Claude Code v2.1.172 or later places in the environment of certain subprocesses, with the value `1`. It appears in subprocesses spawned through the Bash, PowerShell, and Monitor tools, in hook commands, and in status line commands. One kind of subprocess is excluded: stdio MCP (Model Context Protocol) servers started by Claude Code do not have the variable set.

```bash
echo $CLAUDE_CODE_CHILD_SESSION
```